**`access_via` on `claude_security_scan_project_asset_updated`**

`access_via` is an optional, nullable field on the `claude_security_scan_project_asset_updated` activity, the Claude Compliance API record of a change to a repository's scan settings in a Claude Security scan project. The activity comes from `GET /v1/compliance/activities`. When the field has a non-null value, it is one of six strings:

- "member"
- "organization_admin"
- "organization_capability"
- "organization_share"
- "owner"
- "unspecified"